Users on an Enterprise plan may not realize that Claude has gained a new way to use the web in Claude Cowork, because they aren't told automatically when an owner enables it. An announcement through the company's own internal channels can fill that gap. The change worth announcing is the switching on of the Built-in browser setting, which makes Claude's own browser available in the Cowork desktop app.